**Why a token exchange can fail after a federation rule was created successfully**

A Claude API federation rule can be accepted at creation and still refuse to mint a token later. One cause is missing workspace membership: the rule's target service account has to be a member of the workspace resolved for the exchange, and creating the rule never verifies that. The default workspace is the exception, because the service account belongs to it implicitly. Enforcement depends on how the rule is enabled. It applies with `workspace_ids` or `applies_to_all_workspaces`, and not when the legacy `workspace_id` is the rule's only binding.